**Q: I'm nervous about running `/install-github-app` in Claude Code. I remember hearing it goes ahead and modifies your repo. Will I get a chance to back out?**

On a recent enough version, you are asked first. Claude Code 2.1.327, released on November 17, 2026, added a confirmation before `/install-github-app` changes a repository, so the command checks with you ahead of making the change. What you heard may describe versions from before that confirmation existed. To see which version you have before running the command, use:

```bash
claude --version
```

The confirmation step arrived in 2.1.327.